Suppose you have copied the MCP tunnel stack release for Claude Enterprise into your own registry, and you run the stack with Docker Compose. The deployment still has to be told to use those copies. On Compose, that change goes in `.env`, where you set two variables: `PROXY_IMAGE` and `TUNNEL_CLIENT_IMAGE`. Helm installs handle the same step through chart values instead.